Anthropic's customer-escalation skill, part of the customer-support plugin in the anthropics/knowledge-work-plugins repository, lists what bug reproduction steps should record. They note the environment: browser, OS, account type, feature flags and plan level. They capture frequency, stating whether the bug is always reproducible, intermittent or seen only under certain conditions. They include evidence such as screenshots, the exact text of error messages, network logs and console output. They also note what has been ruled out, as in the skill's example "Tested in Chrome and Firefox — same behavior".